The developer of a customer-support bot keeps a refund policy that the agent should consult and a set of case notes that it should update. She has begun writing custom "load note" and "save note" tools for the container on her own infrastructure.

With Claude Managed Agents memory stores in a self-hosted environment, those tools are unnecessary. The SDK worker, `EnvironmentWorker` (Python, TypeScript or Go), adds each store's directory to the file tools' `allowed_roots`. The agent then handles memories with the ordinary `read`, `write`, `edit`, `glob` and `grep` tools. A store attached with `access: "read_only"` is also added to `read_only_roots`, which suits the policy.

She attaches the policy store at session create with this Python value:

```python
resources=[{"type": "memory_store", "memory_store_id": policy_store_id, "access": "read_only"}]
```

The `ant` CLI worker does not mount stores, so she runs the SDK worker.